**Q: One teammate lost the Claude Tag setup link I sent him, and another link went to the wrong person. Can I get the first one back and cancel the second?**

Both actions are in the **⋮** menu on the unused link's row. Select **Copy link for another admin** to copy the link again for the teammate who lost it. That option is offered only until the link expires. Select **Revoke link** on the row for the link that went astray.

To find the rows, go to **Organization settings > Claude Tag** and select the **Claude's connectors** tab under **Claude's access**. A link for a service that already has a connector page is a row in that page's **Access from** table. A link for a service that no connector covers yet sits on the tab under **Setup links waiting for a teammate**. The menu works the same way in both places.